**`com.anthropic.claudecode`**

`com.anthropic.claudecode` is the managed preferences domain in which a macOS configuration profile delivers Claude Code managed settings, the policy an organization deploys to its developers. The profile uses the same top-level keys as `managed-settings.json`. Nested settings are written as dictionaries, and lists are written as plist arrays. For example, `permissions` is a nested setting and becomes a dictionary, and the `deny` list inside it becomes an array.